Mei installs a Claude Code plugin named `deploy-kit` from her team's marketplace, but the `audit-logger` plugin it relies on doesn't come along. That plugin lives in a separate marketplace, `your-shared-marketplace`, and Mei can't edit her team's marketplace configuration.

By default, Claude Code doesn't install a dependency from a different marketplace than the declaring plugin's own. This prevents one marketplace from silently installing plugins from a source the user hasn't reviewed. A marketplace maintainer can permit it through an allowlist, but Mei has her own route: the allowlist check doesn't apply to a dependency she already has installed and enabled at the same scope. If she installs `audit-logger` from `your-shared-marketplace` herself first, at that scope, `deploy-kit` then installs without any change to the allowlist.